A red label has appeared on the session-review page at a drone-survey company, and the on-call engineer, Aiko, has her cursor on the restart command. The company's report-drafting agents run on a self-hosted Managed Agents server, and the page belongs to risk detection, the feature that reviews agent sessions and flags high-risk ones.

Aiko should read the server log first and restart afterward. Many of the messages on that page are explained only in the log. Her cluster is Kubernetes, so the command is:

```
kubectl -n cma-server logs -l anthropic.com/role=server --tail=-1 --prefix
```

Her colleague's test stack runs on Docker Compose, where the same search starts with a different command:

```
docker compose logs migrate cma-server
```